Tomasz, a junior front-end developer, has typed a one-line description of the agent he wants and asks a colleague whether it says enough. She points him to the AI-Assisted Agent Generation Template in the plugin-dev plugin (anthropics/claude-plugins-official), which advises being specific when asking Claude to generate an agent and sets two requests side by side. The one labeled vague is:

```
"I need an agent that helps with code"
```

The one labeled specific is:

```
"I need an agent that reviews pull requests for type safety issues in TypeScript, checking for proper type annotations, avoiding 'any', and ensuring correct generic usage"
```

The second version names the thing under review (pull requests), the language (TypeScript), the concern (type safety) and three particular checks. Tomasz rewrites his line so that it states its target and its checks in the same way.